A furniture retailer is porting its assembly-manual generator from Python to C#. One AI helper writes steps while another lists parts, and editors can halt either helper alone. The developer needs to know what makes that halt hit only one helper.

The generator runs on Claude Managed Agents (beta), where each agent in a multiagent session works in its own session thread. To stop one thread, the client sends a `user.interrupt` event with that thread's ID in `session_thread_id`. The field's spelling depends on the SDK: `SessionThreadID` in C# and Go, `sessionThreadId` in Java, and `sessionThreadID` in PHP.

The port must carry this field over. A `user.interrupt` without it interrupts every non-archived thread in the session, and that includes the primary thread, so the step writer and the parts lister would both stop. In a session with dynamic workflows, an interrupt that names a workflow run's thread stops nothing.